Suppose a bookkeeping plugin listed in an Anthropic directory miscategorizes a shop owner's expenses, and the shop owner brings a claim that names Anthropic because that is where she found the tool. The plugin's author, Gwen, wants to know where she would stand. The Anthropic Software Directory Terms, which apply to anyone who submits an MCP server, Skill folder, plugin, app or other software for listing, address this directly. By submitting, Gwen agreed to indemnify Anthropic and hold it harmless from any claims, damages, or liabilities arising from or related to her software or users' interactions with it. The shop owner's complaint stems from using the plugin, so it is the kind of claim the clause describes. The clause reaches both the software itself and what happens when users interact with it.